**Getting the command-line tool for an agency on Claude for Government**

An agency on Claude for Government that wants its staff to use Anthropic's command-line tool starts with a request to its Anthropic representative. The representative is the route because the tool, Claude Code, is an early access offering within Claude for Government. This request covers the terminal tool that administrators install on agency devices running macOS, Windows, or Linux.